**`ToolResultBlockParamStatus.Running` and its Go counterpart**

`ToolResultBlockParamStatus.Running` (C#) and `anthropic.ToolResultBlockParamStatusRunning` (Go) are typed constants for the `"running"` status of async tools on the Claude Messages API. Assigned to the `Status` member of a tool result, either one says that the call is under way and that another `tool_result` for it will be sent later. The C# target is a `ToolResultBlockParam`, and the Go target is an `anthropic.ToolResultBlockParam`. A block with a status cannot have `is_error` as well.

```csharp
Status = ToolResultBlockParamStatus.Running
```

```go
Status: anthropic.ToolResultBlockParamStatusRunning
```